An event-ticketing company liked how quickly its agent checked a full season of venue listings. To get that speed everywhere, a developer proposes one short rule for the prompt: "always use a workflow run."

That rule is a mistake. A run, in the dynamic workflows feature of Claude Managed Agents (beta), puts several agents to work, and every one of them uses tokens. Fixing the date on a single listing would then pay for a team where the main agent alone would do. Runs belong to the tasks that need them, so the `system` prompt should draw the line:

```text
When you're asked to check more than a few venue listings, start a workflow run that reads them in parallel and combines the findings. Check one or two listings yourself, without a run.
```

The team should also set a session budget while workflows are on. Its amount is in cents, so "500" is $5.